Priya runs her company's build cluster on Kubernetes. One afternoon, test suites in several Claude Code cloud sessions began failing with `Resource temporarily unavailable`, and she spent an hour hunting for a Pod spec field that caps how many processes a pod may start.

No such field exists for this purpose. For runners in a Claude Code self-hosted environment (public beta on Team and Enterprise plans), the cap on Kubernetes is the cgroup's `pids.max`, the file that holds a cgroup's limit. It is set with `podPidsLimit` in the kubelet configuration of the nodes that run the runners, and a Pod spec can't set it.

Two details affect the number she picks. Threads count against the limit just as processes do. The limit is also shared by all containers of one Pod, so another container beside the runner draws from the same allowance.